**Auditing admin changes to an organization plugin marketplace**

To learn when an RBAC custom role gained or lost the ability to manage an organization plugin marketplace, look in the Claude Compliance API activity feed for `marketplace_manager_role_assigned` and `marketplace_manager_role_unassigned`. An admin setting up a GitHub push webhook for a marketplace appears as `marketplace_webhook_provisioned`, and taking it away appears as `marketplace_webhook_deleted`. Making, editing and deleting a marketplace map to `marketplace_created`, `marketplace_updated` and `marketplace_deleted`. These names go in the `activity_types[]` parameter of `GET /v1/compliance/activities`.